`compact-2026-01-12` is the beta header for threshold compaction, the Claude Platform feature that automatically summarizes older context at a token threshold. The feature has beta status on every platform that offers it: the Claude API, Amazon Bedrock, Amazon Bedrock (bedrock-runtime), Claude Platform on AWS, Claude Models on Google Cloud (Anthropic managed), Claude Models on Google Cloud (Google managed), and Microsoft Foundry.